**Q: I keep the MCP Inspector web client open in a browser tab all day, and I'd like to script some changes to my saved servers from a terminal. Will the open web client notice them?**

Yes, it will. If you change the catalog (the Inspector's list of saved servers) with the CLI methods `servers/add`, `servers/edit`, or `servers/remove`, a web client that is already running picks up the change. The CLI writes go through the same code as the web client's own server list.

For example, this command removes an entry along with its stored secrets, and the running web client reflects that:

```bash
mcp-inspector --cli --method servers/remove --server my-renamed-server
```

The write has to target the writable catalog (`--catalog`, `MCP_CATALOG_PATH`, or the default), since these methods refuse `--config`.